**Getting Claude to plan workflows without being asked**

*I keep telling Claude Code to plan a workflow for big tasks. Could it just do that by itself in every session?*

That feature is called ultracode. While it's on, Claude plans a workflow for each substantive task and doesn't wait for your request. To begin sessions with it enabled, add this to any settings file (User, Project, Local or Managed):

```json
{
  "ultracode": true
}
```

Two conditions must both hold before Claude plans workflows: dynamic workflows have to be enabled for you, and your model has to support the `xhigh` effort level. The key is a Boolean and is unset by default, which means ultracode is off, as it also is with `false`.